**Update a Memory on Claude Platform on AWS**

On Claude Platform on AWS, the beta Update a Memory request targets the `aws-external-anthropic.$AWS_REGION.api.aws` host. curl signs it through `--aws-sigv4` and `--user`, using AWS access keys. The documented example adds a session token header, a workspace ID header, the API version and the beta header.

```bash
curl https://aws-external-anthropic.$AWS_REGION.api.aws/v1/memory_stores/$MEMORY_STORE_ID/memories/$MEMORY_ID \
    -H 'Content-Type: application/json' \
    -H 'anthropic-version: 2026-10-21' \
    -H 'anthropic-beta: agent-memory-2026-07-22' \
    --aws-sigv4 "aws:amz:$AWS_REGION:aws-external-anthropic" \
    --user "$AWS_ACCESS_KEY_ID:$AWS_SECRET_ACCESS_KEY" \
    -H "x-amz-security-token: $AWS_SESSION_TOKEN" \
    -H "anthropic-workspace-id: $ANTHROPIC_AWS_WORKSPACE_ID" \
    -d '{}'
```